Nothing passes a certain case: every model, prompt and configuration in a Claude eval scores 0% on it. The tempting conclusion is that the task is very difficult, but a broken case is the more frequent explanation. Running the case's own gold answer through the grader is a quick spot-check, since each case should come with at least one gold answer that the grader accepts. In an eval audit this check is named "reference solution exists and passes."